# Design note: organization-wide control of Claude Code skills

**Context.** Skills reach Claude Code users in three main ways: commits to a Git repository, plugins installed from marketplaces, and enterprise managed settings. Administrators use managed settings both to deploy skills and to control where plugins come from. This note covers each use.

**Deploying mandatory skills.** Each skill is placed in `.claude/skills/` inside the managed settings directory on every machine. On Linux, for example, the path is:

```
/etc/claude-code/.claude/skills/
```

**Why this location wins conflicts.** Enterprise skills rank highest in priority. If a developer has a personal skill, or a repository has a project skill, that shares a name with an enterprise skill, the enterprise version overrides it. This is the reason to choose enterprise deployment for anything that must be the same across the organization: mandatory standards, security requirements, compliance workflows and required coding practices. The test is the word "must."

**Restricting plugin sources.** A marketplace is where users discover and install plugins. The managed setting `strictKnownMarketplaces` limits which marketplaces people can add and install plugins from:

```json
"strictKnownMarketplaces": [
  {
    "source": "github",
    "repo": "acme-corp/approved-plugins"
  },
  {
    "source": "url",
    "url": "https://plugins.example.com/marketplace.json"
  }
]
```

The list names one marketplace by GitHub repository and another by URL. One published sample of this list includes an `npm` entry, which matches nothing, so a `url` entry is used here in its place.